Customer-inquiry-intake, a skill in Anthropic's Claude for Manufacturing plugin, instructs Claude never to silently resolve an ambiguity in an RFQ, the customer's request for a price and delivery date. An ambiguity here means a requirement stated two different ways. The skill rules out two shortcuts by name: settling on the later value and settling on the stricter value. The conflict goes into the ambiguous register instead, with every value found and its source.